**One batch item had `fallbacks`, and everything failed**

*I assumed a bad item in a Claude API batch would fail alone. I put `fallbacks` on a single request and lost the entire submission. Is that a bug?*

That behavior is expected. The `fallbacks` parameter belongs to server-side fallback, the beta feature that retries a refused request on another model, and batch requests don't support it. A single request that sets the field causes the whole batch to be rejected. You get a 400 `invalid_request_error` with this message:

```text
requests[{index}] (custom_id='{custom_id}'): The `fallbacks` parameter is not supported for batch requests.
```

Take the field out of every request in the batch that has it.